A reviewer at a recipe-app company writes a sign-off with a comment in claude.ai, and the page refuses to save it. Guessing that his **Can manage** setting is too weak, he forwards the text to the organization's Owner and asks her to submit it for him.

Handing it up does not get around this kind of refusal. The Security posture page can refuse to save an attestation because of its comment, and role does not affect these refusals. They apply to an Owner just as they apply to a member with **Can manage**, the setting in a custom role's **Security posture** row that already permits attesting.

When the comment is the cause, asking for **Owner access** or passing the task to a Primary owner changes nothing. The reviewer should look at the comment itself rather than at his permissions.